**Q: I noticed something called Three.js 3D Viewer among the plugins for Claude. Is it a finished product, or more of a demo?**

It is presented as a demo. Three.js 3D Viewer is a plugin in the Claude marketplace, listed at claude.com/marketplace/plugins/threejs-3d-viewer, and its one-line description reads: "Demo 3D viewer that renders interactive 3D scenes and models using Three.js". That line gives the plugin's job, which is rendering 3D scenes and models that are interactive, and names its tool, Three.js, a JavaScript library for 3D graphics in the browser. The longer description in the listing also opens with the word "Demo", calling the plugin a demo interactive 3D viewer.